An office manager, Colette, asks her inbox assistant to tidy things up and gets three suggestions: label the urgent support emails, summarize the CEO's updates, or archive hundreds of newsletters at once. She cannot tell which is recommended and which deserves a second thought.

The Actions Specification (v2) of the Claude Agent SDK email-agent demo addresses this with a `style` on each action, the one-click operation shown as a button. There are three values:

- `primary` marks main recommended actions.
- `secondary` marks optional or alternative actions.
- `danger` marks destructive or risky actions, such as delete or bulk archive.

The agent's system prompt tells it to choose the appropriate one. For Colette, labeling could be `primary` and the summary `secondary`, while the bulk archive belongs under `"style": "danger"`.